# Comparison: Checking and Updating Work with the Pitch Agent Plugin

Pitch Agent, an investment banking plugin for Claude, has three components that act on files that already exist: audit-xls, ib-check-deck and deck-refresh. According to the plugin's marketplace listing, they differ in the material they handle and in whether they review it or change it.

| Component | Works on | Purpose |
|---|---|---|
| audit-xls | A spreadsheet | Audit |
| ib-check-deck | A pitch deck or client-ready presentation | Quality review |
| deck-refresh | A presentation | Update with new numbers |

The two checkers look for different things. In a spreadsheet, audit-xls tests formula accuracy and searches for errors and common mistakes. Its scope is adjustable: one selected range, one sheet, or the whole model. Financial-model integrity checks, balance sheet balance among them, are also part of what it covers.

For slides, ib-check-deck serves as an investment banking presentation quality checker. It reviews whether numbers are consistent across slides, whether the data and the narrative align, and how polished the language is.

Unlike those two, deck-refresh changes the content. It puts new numbers into a presentation for quarterly refreshes, earnings updates, comp rolls and rebased market data. The listing ties it to requests such as "update the deck with Q4 numbers" and "refresh the comps", where comps means comparable companies.